Priya, a product manager at a small tooling company, wants a quick picture of what the people shaping long-running jobs and server push in the Model Context Protocol (MCP) are busy with. She has been skimming scattered chat threads and getting nowhere.

The group she is looking for is the MCP Tasks and Events Working Group, and its charter names three active work items. The first is Tasks stabilization and core protocol promotion, which concerns Tasks, MCP's foundation for durable asynchronous execution. The second is SEP-3415, the Events Extension. The third is a reference implementation in Tier-1 SDKs. With those three headings, Priya can sort each thread she reads under the item it belongs to, and she can follow the group's weekly 30-minute working session, published at meet.modelcontextprotocol.io.